Adding one tool to an existing agent in Claude Managed Agents means sending the complete list, old tools plus the new one, since a list holding only the new tool would become the agent's entire tool set. Emptying a list is done with either `[]` or `null`. This wholesale replacement applies to the three array fields of `POST /v1/agents/{id}`: `tools`, `mcp_servers` and `skills`.

An update body that clears the agent's MCP servers:

```json
{"mcp_servers": null}
```